# Forum thread: "I can watch the stream, so why can't I reply?"

**Question.** We run Claude Models on Google Cloud (Anthropic managed). My identity has `roles/claude.viewer`. `GET /v1/sessions/{session_id}/events/stream` works, but `POST /v1/sessions/{session_id}/events` returns HTTP 403. Archiving a finished thread fails the same way. Is something misconfigured?

**Accepted answer.** Nothing is broken. Google Cloud IAM checks one permission per route and returns 403 when the caller lacks it. Your three calls need three different permissions.

The stream works because of `sessions.get`, which Viewer holds. That permission spans nine GET routes: the session itself at `/v1/sessions/{session_id}`, then `/events`, `/events/stream`, `/resources`, `/resources/{resource_id}`, `/threads`, `/threads/{thread_id}`, `/threads/{thread_id}/events` and `/threads/{thread_id}/stream` beneath it. This also means your identity can read every session's full event history.

Posting an event needs `sessions.update`. People sometimes guess `sessions.create`, but that one authorizes `POST /v1/sessions` and nothing else. `sessions.update` is also what `POST /v1/sessions/{session_id}` requires, along with adding, changing or removing session resources. Only the User and Admin roles include it.

The thread call, `POST /v1/sessions/{session_id}/threads/{thread_id}/archive`, is checked against `sessions.archive` rather than `sessions.update`. The same permission guards `POST /v1/sessions/{session_id}/archive` for an entire session, and Viewer doesn't have it.

For sessions, agents, environments and vaults alike, Viewer gets `get` and `list` only. To send events or archive threads, ask for `roles/claude.user` (or `roles/claude.admin`) on the Google Cloud project.